Someone at a furniture-assembly manual publisher proposes titling each worker's panel by splitting its opening instruction at the first colon. The workers are launched by a program the lead agent wrote, and the instruction never shows up on the session's main feed anyway.

In Claude Managed Agents (beta), that program is a workflow: the primary thread's agent writes it and the server runs it. On each thread of the workflow run, the first `agent.thread_message_received` event is the prompt that the workflow wrote. It appears only on that thread's own stream, `/v1/sessions/{session_id}/threads/{thread_id}/stream`.

Its `from_session_thread_id` holds the primary thread's ID, and the API doesn't set `from_agent_name`, so a "from" label needs a fallback. The API doesn't guarantee the prompt's text, so don't parse it. A panel title can use `session_thread_id` and `agent_name` from the `session.thread_created` event instead.